**Q: Linked billing refresh tokens: exact steps and scope string?**

Two steps are needed. First, open your OAuth app in the Claude Console, go to the **Permissions** tab, and turn on **Offline access**. That allows the app to ask for the `offline_access` scope. Second, request both scopes whenever you send a customer to approve:

```
billing:attribution offline_access
```

The `billing:attribution` scope lets the app bill customers, and `offline_access` is the one for refresh tokens, which fetch new access tokens without another approval from the customer. The toggle only permits the request, so you still have to ask for the scope. Turn it on before customers link. Linked billing is in beta on the Claude API.